**The preserved-thinking check on cloud platforms**

The preserved-thinking check verifies that a replayed thinking block still matches the system prompt, tools and messages that produced it, on models such as Claude Fable 5.1. Amazon Bedrock, Claude Platform on AWS, Google Cloud and Microsoft Foundry run it too. Platforms that offer the related betas use the same beta names, and each beta's own page lists its platforms. On every platform, the response is the only place the result is visible. Whether the diagnosis header, which names the first failing block's cause, is forwarded on a 200 is up to the platform.